An MCP client that enumerates a server's skills can get nothing back, yet it can still obtain the entry for a skill whose URI it knows. SEP-2640, the Skills Extension for the Model Context Protocol (created 2026-04-23), illustrates both operations as Python client wrappers in non-normative guidance. Fetching one entry by URI, listed or unlisted, goes through `skills/get` and is named `get_skill`. Paging through the server's listing goes through `skills/list` and is named `list_skills`.

```python
entry = await client.get_skill("skill://acme/billing/refunds/SKILL.md")
skills = await client.list_skills()
```